**`Switched to` notices and model errors behind an LLM gateway**

A `Switched to` notice, or an error such as `There's an issue with the selected model`, is what Claude Code developers see on selecting a newly available Claude model that the LLM gateway hasn't caught up with. The administrator adds the model name to the gateway's routing configuration and then re-runs the routing check. Organizations that distribute `ANTHROPIC_MODEL` or the default-model variables also update their managed settings.